Thomson Reuters, Zapier and Jamf supply the customer stories, and four Anthropic teams (finance, legal, sales and product) supply accounts of production use. Although many examples are drawn from these in-house teams and customers, Anthropic's claim is that the patterns and lessons apply broadly to other companies and industries. The collection is part of the guide Anthropic announced on April 29, 2026 for deploying Claude Cowork.